Both loops in a Go reconnect to a Claude Managed Agents session are followed by their own error check. One loop pages through past events and the other tails live events, and each iterator is asked for its error once its loop finishes. The call for the past events is `history.Err()`, made before tailing begins; the call for the live events is `stream.Err()`. Cleanup of the stream is handled by a deferred `stream.Close()`.

```go
stream := client.Beta.Sessions.Events.StreamEvents(ctx, session.ID, anthropic.BetaSessionEventStreamParams{})
defer stream.Close()

history := client.Beta.Sessions.Events.ListAutoPaging(ctx, session.ID, anthropic.BetaSessionEventListParams{})
for history.Next() { /* past events */ }
if err := history.Err(); err != nil {
    panic(err)
}
for stream.Next() { /* live events */ }
if err := stream.Err(); err != nil {
    panic(err)
}
```